Atlassian MCP, the Claude marketplace plugin that links Claude Code with Atlassian Cloud products, authenticates with OAuth 2.1. Its listing also states that the integration respects the user's existing Jira and Confluence permissions. The permissions that a person already holds in those two products therefore continue to apply when the person works through the plugin.